Task 3 of the initiating-coverage skill, an equity-research skill in Anthropic's financial-services repository, moves from enterprise value to equity value through a fixed bridge. It starts with Enterprise Value, subtracts net debt (debt minus cash), adds non-operating assets, subtracts minority interest and subtracts preferred stock. The figure left at the bottom is Equity Value. This bridge follows the discounting step of the workflow's discounted cash flow analysis.